**`builtinBrowserEnabled` and file uploads in the Code tab**

`builtinBrowserEnabled` was the condition for file uploads, which Claude Desktop v19.39161.1 (2026-12-17) added to the built-in browser in the Code tab on third-party (3P) deployments. Where the setting was on, Claude could put a file from the computer into a web page's upload field. In Auto mode, most of these uploads went ahead without asking, even for files located outside the session's folder. Administrators could limit the files by setting `allowedWorkspaceFolders`.